`injection_location`, which picks the request parts that receive the secret, has two defaulting rules when a Claude Managed Agents `environment_variable` vault credential is created through the API. Omitting the field entirely enables both header and body substitution. Providing the object makes any omitted field default to `false`. The following value on create therefore produces a header-only credential:

```json
"injection_location": { "header": true }
```